**What is the thumbs up / thumbs down feedback setting called in Claude Enterprise?**

*Question:* I'm an Owner on our Claude Enterprise plan. I've been hunting for something labeled "feedback" or "thumbs" and coming up empty. What's the actual name?

*Answer:* Look for "Rate chats." That is the name of the organization setting that controls whether members can send thumbs up / thumbs down feedback to Anthropic. The label doesn't contain the word "feedback" or "thumbs," which is probably why your search missed it. The same name applies on Claude Team plans and Claude Enterprise plans, and as an Owner you are one of the two roles, along with the Primary Owner, that can manage it.